# Worked example: a Claude Team member exports before leaving

Priya belongs to an organization on a Claude Team plan and is leaving it at the end of the month. She wants her chats and a few artifacts. The same rules would apply on an Enterprise plan.

**The button is missing.** Priya finds no "Export data" button, so she asks an owner whether "Allow members to export their own data" is on for the organization. The owner turns it on, and she runs the export.

**What arrives.** The export has her own chats and links to artifacts she owns. The contents of files she uploaded are not included.

**Reading the artifact list.** Each entry has a link, and the list can also show title, description, type, dates, view counts, and how many people an artifact is shared with. Two artifacts are absent. She deleted one of them, and deleted artifacts aren't listed. The other was made in a chat before September 16, 2026, which makes it a legacy artifact, and those aren't listed either. Priya looks in the chat where she made it, because a legacy artifact's text is usually there.

**Keeping copies.** The links work only for an active, signed-in Claude account with access to the artifact, and they fail if the artifact is no longer available. After leaving the organization, Priya may not be able to open them. She opens each artifact now and exports or downloads it wherever that option is available.